**`permissionDecision: "deny"` in a Claude Code `PreToolUse` hook**

Setting `permissionDecision` to `"deny"` is how a Claude Code `PreToolUse` hook, a handler that runs before a tool executes, refuses a tool call. The field sits inside `hookSpecificOutput`, next to `hookEventName` (set to `"PreToolUse"`) and `permissionDecisionReason`, a string explaining the refusal. This output blocks a call and gives the reason that database writes are off limits:

```json
{
  "hookSpecificOutput": {
    "hookEventName": "PreToolUse",
    "permissionDecision": "deny",
    "permissionDecisionReason": "Database writes are not allowed"
  }
}
```